`high`, `xhigh` and `max` are the upper effort levels of Claude Sonnet 5, where effort is the control for how many tokens Claude spends (`output_config.effort` in the Messages API). `high` is the default on both the Claude API and Claude Code, and it suits complex reasoning, coding and agentic tasks in which quality matters more than speed or cost. `xhigh` is intended for the hardest coding and agentic tasks. `max` is for tasks that require the absolute highest capability, with no constraints on token spending.